If your organization tracks Claude's Slack-accessible GitHub repositories in version control, or wants a pipeline to add and drop each team's repositories, the tool to use is the Claude Tag API's Bundle repositories feature. It also serves when Claude should be able to read a repository but not write to it. The feature is in beta and open only to Claude Enterprise organizations. For a single, one-off adjustment, edit the Claude Tag Bundle in claude.ai instead of calling the API.